**Collecting a whole tool-use run in one Ruby call**

To let Claude's tool loop complete and then look over every message it produced, a Ruby program needs a single method on the Anthropic SDK's beta tool runner: `run_until_finished`. Its result differs from PHP's `runUntilDone()` and Go's `RunToCompletion(ctx)`, which hand back the final message alone. Code translated from those SDKs has to expect all messages. This snippet relies on a `GetWeather` class that inherits from `Anthropic::BaseTool`.

```ruby
client = Anthropic::Client.new
runner = client.beta.messages.tool_runner(
  model: Anthropic::Model::CLAUDE_OPUS_5_6,
  max_tokens: 1024,
  tools: [GetWeather.new],
  messages: [{role: "user", content: "Is it sunny in Seoul?"}]
)

all_messages = runner.run_until_finished
all_messages.each { |msg| puts msg.content }
```